Picking between the `ant` CLI worker and an SDK worker is the usual decision for self-hosted Claude Managed Agents (beta), and a custom worker is the route to more control. One setup takes both ready-made options off the table and has you implement your own worker against the Environments Work endpoints. That setup is Claude Models on Google Cloud (Anthropic managed).